Tired of filing tickets and waiting for an analytics team, a regional sales director asks whether her own reps could build the account views they need. She wants evidence that people without technical training have done it.

Anthropic reported such results from its finance and strategy team's work with Claude Cowork. Development velocity moved from weeks to hours, and non-technical team members built interactive dashboards without filing a ticket. One account executive built a book-of-business dashboard with credit usage, per-account ARR (annual recurring revenue), momentum indicators and drill-downs. He uses it multiple times a day, and his manager uses it to look across every rep on her team.

Alerts changed as well, according to Anthropic's guide "How teams at Anthropic use Claude Cowork." When a metric moves, Claude pulls the context and surfaces the likely driver alongside the number.